**Getting page numbers for a PDF citation**

When Claude cites a PDF through the Claude API, the citation locates the passage by page. The values are in `start_page_number` and `end_page_number`. With the Anthropic Python SDK, an application can print them for each such citation on a text block named `content`:

```python
for citation in content.citations:
    if citation.type == "page_location":
        print(citation.document_title, citation.start_page_number, citation.end_page_number)
```

These two fields belong to citations whose `type` is `page_location`, the format for PDF documents; plain text documents produce `char_location` citations.